**A served value that is neither a string nor null**

Suppose a verifier for the beta Access Transparency transparency log receives an event from the Claude Compliance API in which the user profile ID arrives as a number or an object. It should reject the event. Had the value been `null` or left out, the rebuilt log entry (leaf) would simply lack the key, and writing `null` there would be wrong. Had it been a string, even an empty one, that exact string would go in. These outcomes define how an optional field behaves, and `user_profile_id` of leaf version `0x02` is one.